A product manager at a language school tells her team, "We want video in our app." The developers point out that this could mean five different projects, and they need to know which one before picking a toolkit.

The "Choose Your Path" table in `zoom-general`, a skill in the partner-built Zoom plugin for Claude (Anthropic's knowledge-work-plugins repository), separates the options by what is being built:

| Goal | Skill |
|---|---|
| Embed Zoom meetings in an app | `zoom-meeting-sdk` |
| Build a custom web UI around a real Zoom meeting | `zoom-meeting-sdk-web-component-view` |
| Build custom video experiences (Web, React Native, Flutter, Android, iOS, macOS, Unity, Linux) | `zoom-video-sdk` |
| Add pre-built UI components for Video SDK | `zoom-ui-toolkit` |
| Build an app that runs inside the Zoom client | `zoom-apps-sdk` |

The skill's guardrails add that `zoom-video-sdk` is only for a custom session product rather than a Zoom meeting.